**Direct connections and empty proxy values in Claude Code**

A user's own proxy gets turned off when an administrator deploys a blank proxy value to Claude Code, as in `"HTTPS_PROXY": ""`. That is a mistake to avoid on agency devices that reach Claude for Government (where Claude Code is in early access) without an administrator-managed proxy. For such devices, the `env` block of the managed settings, the configuration administrators place at system level, should have no entry at all for `HTTPS_PROXY`, `HTTP_PROXY`, or `NO_PROXY`.